Writing the plumbing between Claude and custom functions is optional. A team can choose between coding each step, from spotting Claude's `tool_use` block to building the `tool_result` that answers it, and letting Anthropic's SDK handle those steps. In the second approach the SDK executes the team's tools and sends the outputs to Claude without further code for the round trip. The SDK feature that does this is the tool runner.